The `tool_use_limit_reached_error` that ends a turn in self-hosted Claude Managed Agents points to one of two situations. In the first, the primary thread produced 500 consecutive replies that called tools, and neither a worker (the process that runs tools such as `bash`) nor a client answered in between. Agents that call only MCP tools can do this, and the limit isn't adjustable. In the second, replies ran out of room during a tool call. That message begins with `This turn stopped because 5 model responses`, and the remedy is requesting the work in smaller pieces.